**Login credentials in the Anthropic Terraform provider**

A login acts in the workspace that you picked while signing in. If you picked none, the Anthropic Terraform provider uses the organization's default workspace. OAuth scope changes this in one case. A login whose only scope is `org:admin` isn't tied to any workspace, which makes it an organization-level credential, the same category as an Admin API key. A provider block using either of those can't set `workspace_id`, so it keeps just the organization pin:

```hcl
provider "anthropic" {
  organization_id = "00000000-0000-0000-0000-000000000000"
}
```